**Q: Got `reload failed: <reason>` in Claude Code. Is any version of my mod still running?**

This shorter form of the message doesn't say, so check it yourself. Run this at the Claude Code prompt:

```
/plugin
```

Then read the `mods active` line. If it names your mod, the last working version is still loaded. If your mod isn't named, or there's no `mods active` line at all, no version is loaded. A narrow terminal can cut names off that line, so widen the window before concluding that yours is missing.

The longer message, `reload failed, the previous version stays loaded: <reason>`, already answers the question. Either way, fix what the reason names and save; a `reloaded` line shows that the change loaded.